Trial and error is how the author of a crossword clue generator has been naming types: type `Beta`, compile, remove it, compile again. The C# file calls Claude's beta Messages endpoint, and the author wants a pattern to remember.

In Anthropic 13.1.0, the names in `Anthropic.Models.Beta.Messages` split into two groups.

- **With the prefix:** message and block types, such as `BetaUserMessageParam`, `BetaMessage` and `BetaToolUseBlock`, plus all block param types.
- **Without it:** `MessageCreateParams`, `MessageCountTokensParams`, `Speed`, `Display`, `Effort`, and helper unions such as `Tool` and `ContentBlock`.

`ContentBlock` is the entry most likely to mislead. An unprefixed helper union of that name exists in the beta namespace, yet the blocks in a beta response are `BetaContentBlock`:

```csharp
foreach (BetaContentBlock block in resp.Content) { /* resp is a BetaMessage */ }
```